**`anthropic.model_request`**

`anthropic.model_request` is an OpenTelemetry span that stands for a single run of a model. The Claude API is its source, both for Messages API requests and for Managed Agents sessions. Its kind is `INTERNAL`, and it never has child spans. A single API request is not limited to one of these spans: when the API runs a server tool, for example, there can be a model request before the tool runs and another after it.